**`claude update` and keeping Claude Code current**

`claude update` forces a native install of Claude Code to update immediately. Native installs also update automatically in the background, so the command is for the times when you want the update right now. Homebrew and WinGet installs are the exception: they do not auto-update. With those package managers, run the matching upgrade command periodically:

```
# Homebrew
brew upgrade claude-code

# WinGet
winget upgrade Anthropic.ClaudeCode
```